**Q: I have no CRM and no accounting software connected, so I figure the speed-to-lead skill in Anthropic's Small Business plugin can't really set up my lead criteria. True?**

That's mistaken. The skill says "Zero connectors is a supported path, not a degraded one," and gives Claude two paths, in order. First, Claude asks you for a couple of lines: what you take on, who you take it on for, how far you travel, and what is too small to be worth it. That must not become a questionnaire. Second, if you would rather not answer, Claude drafts criteria from the inquiries themselves (services, locations, sizes) and confirms the draft once. Either path ends with a written draft, one correction pass, and the criteria saved in the skill's `qualification.md` file.